Visitors to a museum chat with a guide built on Claude Sonnet 5.5, and now and then a long chat dies with an error. The dashboard plots failures per hour, which cannot tell one broken chat failing ten times from ten separate broken chats.

The suspect is preserved thinking, the Claude API check that ties each `thinking` block's `signature` to the system prompt, tools and earlier messages that produced it. A stale block fails again on every later request that replays it, so failures have to be grouped by conversation. For each request, record:

- the conversation id and the turn index
- how many thinking blocks the request replayed
- the HTTP status and, on a 400, the error text
- the request id

The test probe `drop_block_probe.py` records these fields, and production telemetry should record them too. A replayed count of zero means the request had nothing to check.